The "Common Room Signal Types — Interpretation Guide" is a reference file, signals-guide.md, that belongs to the account-research skill of the Common Room plugin, a partner-built plugin in the anthropics/knowledge-work-plugins GitHub repository. It sorts the signals seen on an account into four categories: product signals, which are 1st-party; community signals, which are 2nd-party; intent signals, which are 3rd-party; and relationship signals. For each signal it gives a short statement of what the signal means.